**Q: On a Claude Team plan. The GitHub integration page won't let me connect. Who fixes this?**

Ask someone who manages your organization's settings. On Claude Team and Enterprise plans, connecting a GitHub account is possible only while GitHub is turned on for the organization. If the GitHub integration's page (https://claude.ai/customize/connectors/integration-github) doesn't open, or opens but doesn't let you connect, that person needs to turn GitHub on in **Organization settings > Connectors**, at https://claude.ai/admin-settings/connectors. Once it's on, return to the integration's page and select **Connect** or **Add**, whichever appears for GitHub. After your account is connected, the **+** menu in a chat shows **Add from GitHub**.